**I'm new to content marketing, so forgive the basic question. Why did AirOps think most language models weren't good enough for writing organic content?**

AirOps CEO Alex Halliday described the problem as a balancing act. "There is always a healthy tension in great organic content," he said in Anthropic's case study of the company. "It needs to be a balance between brand, performance, and information gain." In practice, content should reflect the brand's voice, perform well in search so that it reaches its audience, and give readers real information gain. Halliday's view was that most models fail to strike that balance, "either struggling with creativity or instruction adherence."